**When program access can't follow an organization to a cloud provider**

Not every Claude access program works on every platform, and each one publishes a list of those it supports. In one case, access remains on the API, Team plans, and Enterprise plans, because third-party platforms aren't supported yet. An organization relying on it can't yet take that access to Claude Desktop on a cloud provider. The program in question, which is in beta, is the Life Sciences Verification Program.